`"between_tools"` is the `thinking.type` value that Claude Sonnet 5.5 takes in place of `"disabled"` to turn thinking off. It works only at `high` effort or lower. Claude API error messages use the phrase "thinking is disabled" for `"between_tools"` as well as for `"disabled"`, so the effort ceiling that such a message describes applies to this value too. A combination that stays within the limit looks like this:

```json
{
  "thinking": {"type": "between_tools"},
  "output_config": {"effort": "high"}
}
```